An account executive has a call tomorrow with a buyer who has already pushed back on pricing and hinted that another vendor is in the running. He needs to know how to position his product against that vendor, how to respond to the objection, and what his next step in this particular deal should be.

The Klue connector in the Claude marketplace is aimed at this situation. According to its listing, Klue's MCP gives sellers real-time, cited answers on positioning, objections, and what to do next in their specific deals that are in flight, meaning deals still open. With Klue connected to Claude, he can put his three questions to Claude about the deal he is working on, and the answers, as the listing describes them, come with citations.